**Anthropic's eligibility list and the direct-agreement condition**

Anthropic's eligibility list is one of two ways a customer of yours (an "end customer") can qualify for zero data retention (ZDR) on the models that Claude Platform's eligibility check covers. An end customer on the list is eligible if it has a direct agreement with you. The other way is meeting criteria that Anthropic approved in writing, again with that agreement in place. Don't start serving anyone else with ZDR.